**Managing Bedrock agents and memory stores from files**

Files that describe agents and memory stores for the Claude Platform CLI, `ant`, also work on Amazon Bedrock, since the CLI reads the same files there as elsewhere. Four resource types are the exception: a skill, an environment, a vault or a deployment halts the run, because Bedrock lacks them. The requests travel to the same URL as the `beta:bedrock:*` commands. The command that does this work is `ant apply`.